**Spotting a skill your organization already has**

Reviewers on Claude Team and Enterprise plans get a hint when a submitted skill or plugin resembles one the organization already has. They can still approve the submission, and its author never sees the hint. Nothing has to be configured for it. The check is skipped in organizations that have HIPAA, FERPA, zero data retention, or customer-managed keys. Where it does run, the hint shows on the "Requests" tab as a tag reading "Possible duplicate."